**Setting two allowed ranges from the command line**

To leave an organization's IP allowlist holding exactly one IPv4 range and one IPv6 range, send both with the version string from your last read of the list. The credential travels as a bearer token, and the `anthropic-version` line may be dropped because that header is optional.

```bash
curl https://api.anthropic.com/v1/organizations/ip_allowlist \
  -H 'Content-Type: application/json' \
  -H 'anthropic-version: 2026-10-21' \
  -H 'anthropic-beta: admin-ip-allowlist-2026-10-22' \
  -H "Authorization: Bearer $ANTHROPIC_API_KEY" \
  -d '{"ip_ranges": ["192.0.2.0/24", "2001:db8::/48"], "ip_ranges_version": "<version from the read>"}'
```

This curl command calls Replace IP Allowlist, a beta endpoint of the Claude API.